For a year, a code-review service has written each client's account name into `metadata.user_id` on its Claude API requests. The lead engineer assumes this label keeps one client's misuse from affecting the rest.

That assumption is unsafe. Without user profiles, every end customer's requests arrive under the service's organization, and the free-text `metadata.user_id` is the most that tells them apart. Anthropic runs automated safety classifiers over API traffic, so a single client can trigger an enforcement action that applies to the entire organization.

The Claude Platform feature that fits is the user profile, which lets Anthropic distinguish one end customer's requests from everyone else's. The service creates one for each client with `POST /v1/user_profiles` and sends the resulting `uprof_` ID on all of that client's requests. A restriction or ban can then apply to that client's profile alone.